The compliance-check skill in Anthropic's Legal Productivity Plugin gives a five-step approach to regulatory monitoring. The steps are to subscribe to regulatory authority communications (newsletters, RSS feeds, official announcements), track relevant legal publications for analysis of new developments, review industry association updates for sector-specific guidance, maintain a regulatory calendar of known upcoming deadlines, effective dates and compliance milestones, and brief the legal team on material developments that affect the organization's processing activities.